**Q: For government security work, does Claude just find vulnerabilities and patch them automatically?**

Not in the use case Anthropic presents for government cybersecurity teams. There, Claude scans mission codebases for exploitable flaws, ranks what it finds by how risky each finding is, and proposes fixes. The fixes are proposals: the agency's security team approves every patch. Anthropic frames the goal as finding exploitable flaws before an attacker does, and lists the use case on its Claude for government page under the heading "Fix vulnerabilities in mission systems". Claude handles the scanning, ranking, and suggested repairs, while approval stays with the security staff.